A music-studio booking assistant receives a lengthy equipment-catalog tool once a band picks a room, and the developer wants the cached prefix to extend through that tool. To be thorough, the code marks both the outer block and the inner tool for caching.

That double marking breaks a rule of the Messages API beta for defining tools in a message, enabled by the `inline-tools-2026-09-15` header. `cache_control`, the setting that places a prompt cache breakpoint, goes either on the `tool_addition` block or inside the `definition` of the `tool_definition`. It can't go in both.

Two more constraints shape the choice. The breakpoint counts toward the request's breakpoint limit, so it shares that allowance with breakpoints elsewhere in the request. A deferred definition, one with `defer_loading: true`, can't carry `cache_control`, so the developer leaves the marker out of any catalog definition sent as deferred.